**Q: My understanding is that if I change Claude Pro to annual today, I stay on monthly until the current month runs out and the yearly plan starts after that. Correct?**

That isn't how it works. On a Claude Pro plan, the billing period changes from monthly to annual immediately when you click "Confirm subscription." The switch does not wait for your current monthly period to end.

The leftover part of your month is handled as a credit: unused time from the monthly subscription is automatically applied to your first annual invoice. Your next billing date is also counted from the day of the switch, and falls one year later.